**`tool_choice` and the tools-plus-system cache**

`tool_choice` can be set differently on each Claude API request without losing the cached tools and system prompt. The price of changing it is the messages cache, the last of the three prompt-cache tiers (tools, system, messages). Changes to images and to message content have the same limited reach: the first two tiers stay valid and only the messages tier is invalidated. A long conversation history does get rewritten when `tool_choice` changes.